`multiTabSessionPersistence` is the setting that the Form Completion Assistant use case of the partner-built Zoom plugin (anthropics/knowledge-work-plugins) turns on when multi-page forms lose their co-browsing session, the live session in which a support agent guides a customer. Setting `enable` to `true` gives session persistence across page navigation, according to the use case:

```javascript
const settings = {
  multiTabSessionPersistence: {
    enable: true
  }
};
```